Small business owners and staff who want practical AI collaboration skills for research, customer data and operations can learn them in 3.5 hours through Claude Academy's "AI Fluency for small businesses" (8 lessons, 1 quiz). For nonprofit work, where the needs include writing, research, data analysis and adopting AI across an organization, the matching course is the 4-hour "AI Fluency for nonprofits" (9 lessons, 1 quiz). Both use the 4D Framework of Delegation, Description, Discernment and Diligence.